**Matching Format, Valid Syntax and Task Following to graders**

Format (only Python, JSON or regex, with no explanation) and Valid Syntax (the produced code is syntactically valid) are two criteria for a code generation prompt that work well with a code grader, meaning custom code that checks outputs programmatically. Task Following, which asks whether the response directly addresses the user's task with accurate code, is better suited to a model grader, an AI model that assesses the output. Claude Academy's course on Claude with Google Cloud's Vertex AI attributes that fit to the flexibility of model graders.